Extending an agent in the Claude Managed Agents beta starts with deciding what it lacks. Domain-specific context, delivered with progressive disclosure, comes from the `skills` field. Standardized third-party capabilities come from MCP servers, which are declared under `mcp_servers`. The set of tools available to the agent, whether they are pre-built agent tools, MCP tools or custom tools, is assembled in the single field named `tools`.